**Building a sales tracker through the Messages API**

A team that wants a spreadsheet for tracking sales by quarter can send the Claude Messages API a prompt like "Create a quarterly sales tracking spreadsheet with sample data". Two additions to the request make a spreadsheet file possible: an Agent Skill for Excel and the code execution tool that runs it, on a model that supports the tool. The Python SDK arguments are:

```python
container={"skills": [{"type": "anthropic", "skill_id": "xlsx", "version": "latest"}]},
tools=[{"type": "code_execution_20260521", "name": "code_execution"}],
```

The Anthropic-managed Skill doing the work has the identifier `xlsx`.